Two required fields and two optional ones make up the frontmatter, the YAML header of SKILL.md, that `example-skill` lists for Claude Code plugin skills. To identify the skill, an author must set `name`. To say when Claude should use it, the author must write trigger conditions in `description`. A semantic version number can be added in `version`, and license information or a reference to it can be added in `license`. `example-skill` is the reference template in anthropics/claude-plugins-official.